For building and property records in New York City, Claude users can turn to tools such as `akil_building_permits` and `akil_brownfield_sites`. Two more carry building violations in their names, `akil_building_violations` and `akil_building_violation_record`, and another is `akil_acris_transactions`. All five begin with the prefix `akil_`, which marks the tools of the marketplace plugin Akil — New York City.